Nadia runs the bootstrap server for a manufacturer, the HTTPS endpoint that returns each user's Claude Desktop configuration. Half of the fleet upgrades next week and the factory-floor machines follow next month. She started writing version checks so that older apps never receive a newly introduced key.

For new keys, that filtering isn't needed. Claude Desktop versions that predate a key's availability ignore that key in a bootstrap response, so a response can safely carry keys ahead of a fleet upgrade. Nadia can add the key now for everyone. Older installations skip it, and versions that support it read it.

To learn when a key became available, she can check the configuration changelog or the key's `x-availableInVersion` annotation in the response schema. If she ever does need per-version responses, the app sends `Claude/<version>` in the `User-Agent` header of the bootstrap request.